`vertex.WithGoogleAuth(ctx, region, projectID)` and `vertex.WithCredentials(ctx, region, projectID, creds)` are the two functions that the Anthropic Go SDK offers for Claude Models on Google Cloud (Google managed). Both accept a context, a region and a project ID; the second takes a fourth argument, `creds`. They come from this import:

```go
import "github.com/anthropics/anthropic-sdk-go/v2/vertex"
```

The Anthropic-managed offering on Google Cloud uses a different package, `googlecloud`.